Fashion presentations, beauty brands, wedding planning, interior design and boutique businesses are the five kinds of work that one theme in Anthropic's theme-factory skill recommends itself for. The theme in question is Desert Rose, published in the anthropics/skills repository on GitHub, and the recommendation comes from its own file, which describes the theme as soft and sophisticated.